Halima runs the authorization server in front of her company's MCP server for ticket search. Any app can sign itself up on first contact. Her table of sign-ups grows without limit, she wrote a cleanup job for stale rows, and she has only each app's own word for its name.

She is running Dynamic Client Registration (DCR), in which clients send their metadata to a register endpoint just in time. The Model Context Protocol proposal SEP-991, created 2025-07-07, lists these drawbacks: DCR requires servers to manage unbounded databases, handle expiration, and trust self-asserted metadata.

The alternative it proposed is Client ID Metadata Documents. The client's ID is an HTTPS URL, Halima's server fetches the JSON metadata from that URL, and trust flows from the client's domain. SEP-991 is preserved as a historical record, so the current MCP specification governs her implementation.